"You've reached your team's shared daily usage limit" and "You've reached your team's shared weekly usage limit" are Claude messages seen on a Team plan. They mean the plan has a limit on the total usage of the whole team and that the total has been reached. This shared limit is separate from an individual member's own limits, so either message can show up while the member still has personal usage left.